**Is it worth saving the ID that comes back when I create a user profile, or is creation fire-and-forget?**

Save it. Managing a Claude Platform user profile later takes two things: its ID, which starts with `uprof_`, and credentials for the organization that created it. Use the same credentials you created the profile with. Having both lets you do three kinds of upkeep. You can check whether Anthropic has restricted or banned the profile. You can update it when the end customer's details change, for instance after a company rebrands. And you can delete it when the end customer leaves or asks you to erase their data.